**Content and location rules in `ant apply`**

`ant apply` (Anthropic CLI 2.18.0 or later) identifies Claude Managed Agents resources during a directory walk partly by content and location. A file counts if it has a top-level `type:` key. It also counts if it sits directly in `agents/`, `environments/`, `memory_stores/`, `vaults/` or `deployments/`. Any directory holding a `SKILL.md` is applied as a skill. Certain filenames qualify as well, under a separate rule, and the walk descends to any depth.